When skill ideas need to match the exact tools and frameworks of a codebase, web search is the method that Claude is instructed to use. The instruction comes with the statement that the skills already listed are common patterns. It sits near the top of the skills reference file of claude-automation-recommender, the skill in the claude-code-setup plugin that recommends Claude Code automations for a codebase.